**I turned on `permissions.blockWritesOutsideWorkingDirectories` in Claude Code. Shell commands can still write elsewhere, correct? What do I use for those?**

Correct, that setting does not cover shell commands. It makes three Claude Code tools, Write, Edit, and NotebookEdit, refuse paths outside your working directories, and a shell command is not one of them.

For shell commands, Anthropic's changelog points to sandboxing: "Use sandboxing to limit where shell commands write." The two controls therefore handle different routes to the file system. The setting keeps the three file tools inside the project, while sandboxing limits the locations that shell commands write to. MCP tools and hooks also fall outside the scope of `permissions.blockWritesOutsideWorkingDirectories`.